An operations lead at a property firm tested three Claude models on pulling fields out of inspection reports. The cheapest one fell short of the score she requires, and she wants an ordered plan instead of guesswork. Claude Academy's Introduction to Evals course gives a prompt-first workflow for a model that misses its accuracy floor, the minimum eval score you require before using it:

1. Read the failed cases and find what they share.
2. Choose fixes for the unsupported answers, meaning answers the document doesn't back up.
3. Write the changes into the prompt.
4. Rerun the same cases on the same models.
5. Check every column of the results, then decide on an upgrade.

The upgrade decision comes last, since a bigger model raises the price of every request sent after the switch.